A request opens with "Answer in English" in `system`. Ten turns in, the operator adds "Answer in French," and later still "Answer in German," each as a `role: "system"` entry in `messages`. With Claude Opus 5.6 on the Claude Messages API, French takes precedence for the turns after the first entry, and German takes precedence after the second. The reason is the precedence rule for mid-conversation system messages: for subsequent turns they override conflicting top-level `system` text, and a later one overrides an earlier one.